**Scheduled tasks in Claude Cowork**

A scheduled task in Claude Cowork runs work at set times, for example every weekday at 9am. There are two ways to create one: ask Claude to set it up, or open Scheduled in the sidebar. One condition applies when the task uses a folder on your computer. The computer must stay on and awake, with the Claude desktop app open, so that Claude can access the folder.